**Two instruments for preserved thinking: the pair diff and the probe**

Claude Fable 5.2, Claude Mythos 5.2, Claude Fable 5.1, Claude Mythos 5.1, Opus 5.5+, Sonnet 5.5+ and Claude Haiku 5.5 sign each `thinking` block with a record of the `system` prompt, `tools` and messages that preceded it. A Claude API harness that later rewrites any of that history invalidates the reasoning after the edit. Repairing such a harness relies on two measurements that answer different questions.

The *pair diff* asks whether one particular fix worked. It is the output of `prefix_diff.py` on a conversation's first-break pair, the two requests between which the history first changed. Each printed line, called an attribution line, stands for a single edit made at a single place in the code. `system[0] changed at char 78` is an altered system prompt, and `messages[2] (user) content[1] (text) removed` is a content block that vanished. A fix is right when its own line leaves the output, and a diff whose line goes to MATCH is kept.

The *probe* asks whether conversations now keep their reasoning from end to end. It replays a slice, meaning a fixed set of conversations. It belongs after every attribution line on the first-break pair has been cleared. At that point it runs on the same slice as before, and two figures are compared with the previous kept state: the share of conversations with a break, and the first-break turn.

Reaching for the probe too early misleads. While any edit survives on the first-break pair, the drop count cannot move, so a correct single fix produces an identical probe result. Reverting on that result discards good work, and the pair diff is the evidence to read. Keep-or-revert decisions rest on the whole slice, never on a swing in one conversation.